Two subsidiaries of a retailer both see OAuth sign-in fail for MCP servers that Claude Enterprise reaches through an MCP tunnel. One has a private identity provider. The other's is on the internet but accepts only approved IP addresses.

By default, Claude learns the OAuth endpoint URLs from two metadata documents: the authorization server's metadata and the MCP server's `/.well-known/oauth-protected-resource`. That default breaks in both setups. Sign-in fails when a private authorization server lists internal hostnames, which is usual. It also fails when a public server's source-IP allowlist blocks Anthropic's outbound IP addresses.

Either subsidiary fixes it by choosing one of two methods:

* **Tunnel OAuth configuration:** a connector setting holds the URLs, and the documents stay as they are.
* **Split metadata:** the documents list one hostname for browsers and a tunnel hostname for Claude.